**Claude Fable 5.2, Fable 5.1, and Fable 5 for commercial customers**

Claude Fable 5.2, Claude Fable 5.1, and Claude Fable 5 are open to all of Anthropic's commercial customers under the standard Covered Model policies. A Covered Model is a Claude model that Anthropic has designated for additional safeguards because its capabilities create elevated risk if misused. Under the standard policies, prompts and model completions are kept for at least 30 days by default and then deleted automatically. The exceptions are data that is subject to a safety investigation and data that Anthropic is legally required to maintain.